**Comparison: verifying, calculating, answering and drafting in Lawtern**

The Lawtern plugin for Claude, which deals with Polish and EU law, contains eight skills: `asystent`, `orzecznictwo`, `podmioty`, `pytanie-prawne`, `redakcja`, `spory`, `terminy` and `umowy`. Four of them show how much the skills differ in what they work on and what they yield. In every case Lawtern's listing describes the answers as informational and not as legal advice.

`podmioty` and `terminy` rest on different resources. The former relies on registers: it verifies a counterparty, a client or a company in KRS (extract and history of representation), CEIDG, REGON, the VAT White List (Biała Lista VAT, including the bank account), VIES and CRBR, where it checks beneficial owners. The latter relies on Lawtern's calculators, working out limitation periods, statutory interest, interest for delay, and the end of civil and procedural deadlines, also where e-Doręczenia, PUE ZUS or the information portal is involved.

`pytanie-prawne` and `umowy` differ in both subject and legal scope. A question is the starting point for `pytanie-prawne`, which responds under Polish or EU law across fields including tax, administrative, data protection, consumer, labor, family, inheritance, real estate, civil, and criminal and petty offenses law. Documents are the subject of `umowy`, which is framed under Polish law. It covers contracts, annexes, settlements and terms and regulations, offering analysis, risk audit, editing and preparation for types such as NDA, IT, IP, B2B, SaaS, body leasing and legal services.